**Pointing self-hosted sandboxes at a different API address**

Tomasz looks after two Kubernetes clusters. One talks directly to `https://api.anthropic.com`, and the other has to use a custom address for the API. He assumed that the second would need its own build of the dispatcher, the program that hands sessions to sandboxes, and he had started planning a fork.

No fork is needed. The self-hosted sandboxes for Claude Managed Agents (the dispatcher, the sandbox image and the Helm chart in the `sandboxes/` directory of anthropics/anthropic-cli) work against `https://api.anthropic.com` and against a custom API base URL alike. The two setups differ in a single place: the base URL stored in one Kubernetes Secret. Tomasz deploys the same pieces to both clusters and puts the custom base URL in that Secret on the second one.